Each revision of a skill gets tested in full and shown to the user again. Once the changes are applied, every test case runs afresh, baseline (comparison) runs included, with results going to a new directory named `iteration-<N+1>/`. The review viewer is then started with the `--previous-workspace` flag aimed at the prior iteration. Claude waits until the user reports finishing, reads the new feedback, makes further improvements and goes around again. This cycle is "the iteration loop" of Anthropic's skill-creator skill in the claude-plugins-official repository.